**What to look for after the first token exchange**

After registering an issuer, a service account and a federation rule for a Kubernetes cluster, a developer wants evidence that the pod can authenticate to the Claude API. The evidence is the response to the Workload Identity Federation (WIF) token exchange. On success it holds a token whose first characters are `sk-ant-oat01-` and a duration measured in seconds. The token arrives in the field named `access_token`, and the number of seconds arrives in `expires_in`.